A new Azure workload joining an existing Claude API federation setup can request Microsoft Entra tokens for the same audience that the tenant's other workloads use. The first workload in a tenant has no such audience yet, and Entra will issue it nothing, because a requested audience must exist there as an app registration with a service principal. Creating that single shared app registration is the "register the token audience" step, which opens the setup.